Before relying on Leadfeeder data in Claude, a user can have three things checked: whether the account is configured, whether ICPs (ideal customer profiles) exist, and whether visitors to the website are actually being tracked. The Leadfeeder plugin handles these in a one-time setup and readiness check that finishes by running a sample. The skill responsible is named `a-getting-started`.